# Retention and Churn Measures Compared

Anthropic's unit-economics skill, part of the private-equity plugin in the anthropics/financial-services repository, uses several measures of how well a company keeps its annual recurring revenue (ARR) and its customers.

| Measure | Definition | Best-in-class | Good | Concerning |
|---|---|---|---|---|
| Gross retention | % of beginning ARR retained, excluding expansion | >95% | >90% | <85% |
| Net retention (NDR) | % of beginning ARR retained, including expansion | >120% | >110% | <100% |
| Logo churn | % of customers lost | — | — | — |
| Dollar churn | % of revenue lost | — | — | — |
| Expansion rate | Upsell plus cross-sell as % of beginning ARR | — | — | — |

Gross and net retention differ in one item, expansion. That item is a stage of the ARR bridge, which starts at Beginning ARR, passes through New, Expansion, Contraction and Churn, and finishes at Ending ARR. The skill also asks that contracted ARR be differentiated from actual recognized revenue.

A hypothetical bridge shows why the difference matters. Suppose Beginning ARR is $10.0M, New is $3.0M, Expansion is $2.5M, Contraction is zero and Churn is $1.8M, giving Ending ARR of $13.7M. Gross retention is 82%, which is in the concerning range. The expansion rate is 25%, so net retention reaches 107%, which is above the concerning line though short of good. The skill warns about this pattern: NDR above 100% can mask high gross churn when expansion is strong enough, so both figures should always be shown.

Logo churn and dollar churn form a second pair. One counts customers and the other counts revenue, and the skill notes that the two are often different.